`minItems` and `maxItems` are optional number properties on the two multi-select enum schemas for Model Context Protocol (MCP) elicitation forms in version 2026-07-28, `TitledMultiSelectEnumSchema` and `UntitledMultiSelectEnumSchema`. `minItems` gives the minimum number of items the user selects, and `maxItems` gives the maximum. This field calls for one or two colors:

```json
{
  "type": "array",
  "minItems": 1,
  "maxItems": 2,
  "items": { "type": "string", "enum": ["Red", "Green", "Blue"] }
}
```